# One variable, two directions: `CLAUDE_CODE_ENABLE_PROMPT_SUGGESTION`

Claude Code can propose your next prompt after each response, a feature called prompt suggestions. The environment variable `CLAUDE_CODE_ENABLE_PROMPT_SUGGESTION` adjusts the feature in either direction, depending on its value.

| Value | Effect |
| :- | :- |
| `true` | The skip for accounts nearing their usage limit doesn't apply until the limit is reached |
| `true` | The normal frequency returns after Claude Code has reduced it |
| `false` | Prompt suggestions are disabled entirely |

## When `true` helps

Without the variable, Claude Code withholds suggestions both when your account is near its usage limit and when it's at the limit. The value `true` removes only the early part of that behavior.

Claude Code also offers suggestions less often after you ignore many consecutive ones, and announces it with `Showing fewer prompt suggestions · use one to bring them back`. Using a suggestion undoes the reduction, and so does `true`.

## When `false` helps

```bash
export CLAUDE_CODE_ENABLE_PROMPT_SUGGESTION=false
```

This is one of three ways to switch the feature off. The others are the **Prompt suggestions** toggle in `/config` and `promptSuggestionEnabled` set to `false` in your settings file. If the variable and the setting disagree, the variable wins.

## What precedence means for administrators

Because the variable outranks the setting, an organization-wide shutdown takes two entries in managed settings. The first sets `promptSuggestionEnabled` to `false`. The second sets `CLAUDE_CODE_ENABLE_PROMPT_SUGGESTION` to `false` under the managed `env` key, which stops users from turning suggestions back on with a variable of their own.